**Q: The GitHub OIDC subject is always `repo:<owner>/<repo>`, so I can type that into the sign-in setup for the Claude Security action, correct?**

No, that is only one of two forms. The Claude Security plugin's CI guide, which assumes GitHub's default subject template, gives the subject as `repo:<owner>@<owner-id>/<repo>@<repo-id>`. The shorter `repo:<owner>/<repo>` applies to an older repository without immutable subject claims. Renaming or transferring a repository can change the form, and the wrong form fails the sign-in. Print the real value rather than guessing it:

```bash
gh api repos/OWNER/REPO/actions/oidc/customization/sub --jq .sub_claim_prefix
```